A graduate student is analyzing interview transcripts for a thesis and hits the Claude Pro plan's limit each afternoon. His workaround is to split the work across days, which drags out a deadline week. He wants to know exactly how much more room an upgrade buys.

The Claude Max plan gives five times the Pro plan's usage, and the multiplier applies to two windows: every five hours and every week. So both his afternoon sessions and his total for the week get five times the Pro allowance. Max still has limits, though. If five times Pro turns out not to be enough for his project, the next step up for an individual is the Claude Ultra plan, which is meant for people who need more usage than Max provides.